**Extension points of the security-guidance plugin**

The security-guidance plugin for Claude Code has two extension points. A Markdown guidance file, `.claude/claude-security-guidance.md`, supplies context to the model-backed reviews, meaning the end-of-turn review and the commit and push review. A YAML or JSON patterns file, such as `.claude/security-patterns.yaml`, adds rules to the string match that runs on each file edit. Both are additive: they can introduce new checks, but they cannot disable the built-in ones.